**Python snippet wanted: long spec, cited answers, cached between calls**

*Anthropic Python SDK, Messages API. What does the request look like?*

One `document` block carries both settings, and a `text` block with the question comes after it:

```python
client = anthropic.Anthropic()

response = client.messages.create(
    model="claude-opus-5-6",
    max_tokens=1024,
    messages=[{
        "role": "user",
        "content": [
            {
                "type": "document",
                "source": {
                    "type": "text",
                    "media_type": "text/plain",
                    "data": long_document,
                },
                "citations": {"enabled": True},
                "cache_control": {"type": "ephemeral"},
            },
            {"type": "text", "text": "Which inputs does the spec require?"},
        ],
    }],
)
```

Here `long_document` is a string holding your spec. The `citations` setting lets `claude-opus-5-6` answer with pointers to the passages that support its claims, and `cache_control` caches the document content. Later requests that send the same document benefit from that cache. One condition applies: the document has to reach the minimum cacheable length.